A developer on a library catalogue system has asked Claude to suggest subject headings for a shipment of donated books, all submitted as one group. When processing finishes, she guesses at the obvious method name and writes `$client->messages->batches->results($batch->id)`, which doesn't work.

The Claude PHP SDK has no `results()` method for the Message Batches API, the feature that handles many message requests submitted together. The one method for reading a batch's output is `resultsStream()`, which she iterates with `foreach` once the batch's `processingStatus` is `'ended'`:

```php
foreach ($client->messages->batches->resultsStream($batch->id) as $entry) {
    if ($entry->result->type === 'succeeded') {
        $headings[$entry->customID] = $entry->result->message;
    }
}
```

Entries come back in any order, which is why the loop stores each response under `$entry->customID`, the label she gave that book's request when creating the batch.